A scientist who is also a founder used Claude as the main coding partner to build a complete software stack for biodiversity discovery. That stack belongs to BioKEA, and the account of how it was built is presented in a Code with Claude session called "Claude can code, experts still matter: building BioKEA's biodiversity stack."